**JA3, JA4 and source addresses on requests from Anthropic**

JA3 and JA4 are TLS fingerprints, and Anthropic advises against using them to identify the requests it sends to your systems: a software update on Anthropic's side can alter the fingerprint at any time. The source address carries limited information too. A request from Anthropic's outbound ranges, `160.79.104.0/21` and `153.61.208.0/20`, did come through Anthropic, but all customers share those ranges, so the address doesn't reveal which customer sent it.